**Aren't Amazon Bedrock and Claude Platform on AWS just two names for one thing? I planned my tool runner work assuming so.**

They are separate platforms, and the Claude SDK tool runner covers different APIs on them. The tool runner is the helper that automatically runs your tools when Claude calls them.

On Amazon Bedrock and on Amazon Bedrock (bedrock-runtime), its support covers one API, the Messages API, in beta for all models. On Claude Platform on AWS, it covers two: the Messages API and Managed Agents, each in beta for all models.

If your plan involves only Messages API requests, all three platforms have tool runner support. If it includes running tools for a Managed Agents session's custom tool calls, Claude Platform on AWS is the one of the three that supports it.